To force a fresh account choice, a developer on a school-newsletter drafting tool appends `prompt=select_account` to the link that districts follow to pay for their own Claude usage. When that changes nothing, she tries `login_hint` with the district office's address. The page still shows the same account.

Neither attempt can work. Linked billing, the beta Claude API feature that lets a customer's Claude organization cover an app's usage, runs its approval page on `auth.claude.com`. That page takes whichever Claude account is already signed in to the browser and offers only the Claude organizations of that account. The OpenID Connect parameters `prompt=select_account` and `login_hint` don't alter this, and the app has no way to pick the account. She can drop both parameters and tell district staff to check the account that the page displays, switching there if needed.